**Why would something a user did locally in Cowork be missing from the session's Compliance API transcript?**

Capture happens at the Claude API, not on the device. A local session, meaning one that runs on the user's machine, is recorded only as its requests reach the Claude API. On-device activity that never reaches the API is not captured, so the transcript shows what Claude was asked to do and what it returned. Two more omissions are by design and apply to every Compliance API session transcript, local or remote: thinking blocks and tool definitions are never included. Tool calls and their results do appear, along with user prompts and assistant text.